An electronics forum's helper bot answers casual questions on Claude Sonnet 5.6 at `low` effort. When a member posts a full circuit description and asks why it oscillates, the bot only realizes after reading the post that this very reply deserves more thought.

Per-message effort, in beta on the Claude API, allows the change to apply at once. When the effort `system` message sits directly after a `user` turn with new input, Claude's reply to that turn uses the new level:

```python
messages += [
    {"role": "user", "content": "Why does my op-amp circuit oscillate at unity gain?"},
    {"role": "system", "content": [], "output_config": {"effort": "high"}},
]
```

The top-level value stays `low`, and the request includes the `mid-conversation-output-config-2026-07-01` beta header. The raised level is not a one-time boost: `high` holds for later turns, so the bot needs another effort message to return to `low`.